Adding a new project that will send end customers' user profile IDs to Claude on Google Cloud has a sequence. If your product offers zero data retention (ZDR) and the project is for customers who aren't eligible for it, begin with the guidance on keeping ZDR off a Google Cloud project. Next, connect the project to the organization where the profiles are created. Finish by reporting the linked project to your Anthropic account team. This per-project linking is how Claude Models on Google Cloud (Google managed) is set up.